**Three accounts linked, one message to send**

A vendor of customer-support software runs Claude through two AWS accounts and one Google Cloud project, and it wants to send user profile IDs. Its developer linked all three in Anthropic's Verification Portal from the organization that creates the company's user profiles, which is the right one for this purpose. Each account's page shows **Linked**, and the developer looks around the portal for whatever comes next.

The remaining step is a message. When you link in order to send user profile IDs, tell your Anthropic account team which accounts or projects you linked. Here that means naming both AWS accounts and the Google Cloud project. Note that the portal lists a Google Cloud project by its project number, not by the project ID entered during linking.